An exception inside a tool does not need to crash a Claude API agent. The code catches it, puts the error text in `content`, and returns it in the same `tool_result` block type used for successes. One added flag tells Claude that the call failed: `is_error`, set to true. In Python, with `run_tool` as the application's own dispatcher:

```python
try:
    result = run_tool(block.name, block.input)
except Exception as exc:
    tool_results.append(
        {
            "type": "tool_result",
            "tool_use_id": block.id,
            "content": str(exc),
            "is_error": True,
        }
    )
```

Here `block` is Claude's `tool_use` request, and `tool_results` is the list that goes back in the next user message.